**Q: Our test organization in Claude isn't the one that owns our directory listing, and the listing isn't marked for auto-connect yet. How can we still test at the listing's URL?**

Anthropic has to enable Enterprise Managed Auth for that organization. First, pick an organization that doesn't have your connector from the Connectors Directory, and add a custom connector there at the listing's URL. Then email `mcp-review@anthropic.com` and include:

- your listing's name
- whether you need a tenant ID (your ID for the customer's workspace)
- the **Organization ID**, found under **Organization settings > Organization and access**

The organization must be on a Claude Team or Enterprise plan, and the tester signs in as an Owner or Primary Owner. Testing at a different URL, such as a staging deployment, avoids this request.